**Contextual embedding similarity: a semantic check on summaries**

Contextual embedding similarity tests whether a summary written by Claude captures the semantic meaning and context of a reference summary. Both texts are turned into embeddings, which are vector representations. The similarity between the two vectors is then calculated, often with cosine similarity. A higher score indicates that the meaning was captured, even if the exact wording differs from the reference.